Counting how often the executor model actually consults the advisor becomes necessary once a call can only be requested, not forced. This happens with the advisor tool (beta on the Claude API) when `tool_choice` would return a 400 error, either because the executor rejects forced tool use or because manual extended thinking is on. What remains is prompting, which may or may not produce a call. An Opus executor gets its own approach for increasing advisor calls, and any other executor gets a reminder user message known as the mid-conversation nudge.